A nonprofit's annual-report generator currently stitches long documents together by hand, asking Claude to "continue from here" whenever text stops. The volunteer developer wants a supported way to continue, and the organization may move from the Claude API to Microsoft Foundry next year.

Resumable Messages is the feature for resuming a paused turn. It is in beta, and its beta header is:

```
resumption-2026-10-08
```

The move would not take the feature away. It has beta availability on the Claude API, Microsoft Foundry, Claude Platform on AWS, and Claude Models on Google Cloud, in both the Anthropic managed and the Google managed form. Amazon Bedrock and Amazon Bedrock (bedrock-runtime) offer the beta too, with restrictions: neither has it in AWS GovCloud, and bedrock-runtime supports it only through InvokeModel.